A data journalist on Debian has turned on virtualization in her laptop's firmware and installed Claude Desktop from Anthropic's apt repository. She wants Claude to run cleanup commands on her local datasets, but she has never given her own account any extra rights.

That is the step still open. For Claude Cowork to run commands on a Linux computer, the user needs permission to use hardware virtualization (KVM), and that permission comes from belonging to the KVM group. She adds herself with this command:

```
sudo usermod -aG kvm $USER
```

Afterward she has to log out and back in.

The step applies to Cowork and Unified Claude in Claude Desktop on Linux (beta). Virtualization is needed only for local commands, because unified Claude runs tasks in the cloud. Cowork, which takes on complex, multi-step tasks without a terminal, requires a Pro, Max, Ultra, Team or Enterprise plan.